Deployments, the Claude Managed Agents resource used for scheduled agents, are newer than the rest of the Managed Agents surface. An installed CLI or SDK may not yet expose `ant beta:deployments`, `client.beta.deployments` or `client.beta.deployment_runs`. Check the CLI from a shell:

```sh
ant beta:deployments --help
```

Check the Python SDK on the client object:

```python
hasattr(client.beta, "deployments")
```

If support is absent, send raw HTTP to `POST /v1/deployments` with the `managed-agents-2026-04-01` beta header.